**Which Knowledge Graph tools does k12-lesson-plan-creation use for ELA?**

Two. For English Language Arts (ELA) lessons, the `k12-lesson-plan-creation` skill in Anthropic's k12-teacher-skills repository lists these Learning Commons Knowledge Graph tools as available:

- `find_standard_statement`, which resolves the academic standard the lesson targets
- `find_learning_components_from_standard`, which supplies sub-skill descriptions for that standard

The skill calls them in that order. The second takes the `caseIdentifierUUID` value that comes from the standard chosen in the first call. The ELA list is shorter than the one the same skill gives for Mathematics, which has seven tools.